**When a gateway policy arrives too late to block the official marketplace**

Blocking the `claude-plugins-official` marketplace only in a Claude apps gateway policy can leave the first start of Claude Code uncovered. The registration may happen ahead of gateway sign-in, at a point when the machine has received no policy. The fix is to deliver the blocking choice, for example a `strictKnownMarketplaces` allowlist without that marketplace, in two places. One is the `cli` or `code` block of the gateway policy, and the other is client-side managed settings.